The Argo CD Application of a departing Claude Enterprise MCP tunnel install is deleted once its pods are gone, and automated sync is turned off before anything is stopped. With `kubectl apply`, Kustomize included, you delete the resources in the install's manifests from the cluster at that same point. Both tools follow the Helm instructions wherever they have none of their own, leaving out `helm uninstall` and the `&&` before it:

```bash
kubectl -n mcp-tunnel scale deployment/mcp-tunnel --replicas=0
kubectl -n mcp-tunnel wait --for=delete pod --timeout=330s \
  -l app.kubernetes.io/instance=mcp-tunnel,app.kubernetes.io/component=gateway
```